**Getting more than 20 user profiles per request**

A plain request to list user profiles on the Claude API returns at most 20 of them. To raise that ceiling as high as 100, or lower it as far as 1, send a number in the `limit` query parameter of `GET /v1/user_profiles`, the List User Profiles endpoint. One hundred is the largest page size that the endpoint allows.

```http
GET /v1/user_profiles?limit=100
```